In the Claude Enterprise Analytics API, user activity means per-user daily metrics grouped by Claude product. Chat metrics cover conversations, messages, projects, files, and artifacts. Claude Code metrics cover sessions, commits, pull requests, lines of code, and tool actions. Chat and Cowork unified, which brings Cowork's features into claude.ai chat, contributes chat activity and Cowork sessions. Other Claude products are included as well. The API is available to Claude Enterprise organizations.